Two abilities stood out for Qodo's code review work, in the account of its Product Manager, Avishay Bikowsky. One was finding high-impact code suggestions that fit a company's engineering policies. The other was describing code changes accurately, so that reviewers understand them faster. Quoted in Anthropic's customer story on Qodo, Bikowsky said these let the company deliver exceptional results, and the model he credited was Claude Sonnet 4.